The message below belongs to Claude API requests that combine extended thinking (the deprecated fixed budget for earlier models) with the interleaved thinking beta, `interleaved-thinking-2025-05-14`:

```text
`thinking.budget_tokens` should not exceed maximum possible tokens in the context window.
```

It arrives as a 400 `invalid_request_error` and says that the budget is larger than the model's context window. Setting `budget_tokens` to the context window size, or to anything smaller down to the 1,024 minimum, resolves it. The beta enables thinking after tool results and works only on certain models.